An identifier typed into a PHP source file bothers the operations engineer at a drone-survey firm. The firm's report generator uses Claude Platform on AWS, and she wants the workspace set in the server's deployment settings, alongside the rest of the configuration.

The Anthropic PHP SDK allows that. Its client for Claude Platform on AWS, `Anthropic\Aws\Client`, takes the workspace ID in one of two ways. The current code passes it as a named argument:

```php
$client = new Anthropic\Aws\Client(workspaceId: $workspaceId);
```

The alternative is to set the environment variable `ANTHROPIC_AWS_WORKSPACE_ID` on the server, which lets the ID leave the source file.

Two conditions apply either way. The client is in beta, and it requires `aws/aws-sdk-php` as a soft dependency, so the report generator needs that package installed to use this client.